Totals in the weekly report for a call-center summarizer look too small. The company runs Claude Platform on AWS with workspaces in two regions, and the report script sends a single request to one regional endpoint.

The missing spend belongs to the other region. On Claude Platform on AWS, a request to the beta Usage and Cost Analytics API (`GET /v1/organizations/analytics/usage` for tokens and requests, `GET /v1/organizations/analytics/cost` for USD) covers only the workspaces in the region of the endpoint that received it. The script should query each region's endpoint and add the results together.

The IAM actions `ListAccountUsage` and `ListAccountCost` authorize these calls, so the script's AWS credentials need them; Admin API keys don't work on this platform. Switching to the older reports isn't an option either, since neither `usage_report/messages` nor `cost_report` is available on Claude Platform on AWS.